**Overview first, detail when wanted**

A founder and her only engineer need to review the same plan. She wants the gist; he wants to follow it down to the code. Writing two documents seems wasteful.

A page made by html-plan, a community plugin for Claude, serves both readers because it arranges the plan as a tree of claims. The tree has a Title and three levels beneath it, and each answers its own question. The Title answers "What is this?", level 1 answers "What can someone now do or see?", level 2 answers "How does that work?" and level 3 answers "Where?"

When the tree is closed, it is the summary, which is all the founder needs to read. The reader opens it one level at a time, so the engineer can keep expanding until he reaches level 3, where the code is shown.